Priya has just joined a small media agency that buys ads through Google Display & Video 360, usually shortened to DV360. Her week covers planning new campaigns, watching spend, checking ads and building reports, and she wants to know whether one add-on for Claude spans that range of work.

The Claude marketplace lists a plugin called Display & Video 360 Skills - Automations.app. According to its listing, the plugin provides 12 AI agent skills for DV360, covering programmatic campaign planning, PMP deals, pacing, creative, Floodlight, reporting and experiments. Those areas match the tasks on Priya's list, and each named skill handles one kind of job, such as `dv360-budget-pacing` for budget pacing.

To get the plugin, she opens https://claude.com/marketplace/plugins/display-video-360-skills-automations-app and selects "Add to Claude", which opens in a new tab.